**`phone:write:role` and `phone:delete:role`**

`phone:write:role` and `phone:delete:role` are Zoom Phone granular OAuth scopes that each cover two endpoints. The write scope applies to Duplicate a phone role and to Add phone role targets. The delete scope applies to Delete a phone role and to Delete phone role targets. This mapping, with an `:admin` and a `:master` variant for each scope, is recorded in the Zoom plugin's `granular-scopes.md` in Anthropic's knowledge-work-plugins repository.

```
phone:write:role:admin     phone:write:role:master
phone:delete:role:admin    phone:delete:role:master
```